**Q: Well, this is awkward. My company has two Claude organizations, and our Cyber Verification Program approval came through on the one we don't use for security work. How do we sort that out?**

You have two options. The first is to apply again, this time from the organization where you'll actually use the Cyber Verification Program (CVP). The second is to ask your Anthropic account team for help.

In CVP, each Claude organization needs its own application, which is why the organization you apply from matters. If you reapply, confirm that you're applying from the right one before submitting, because a CVP application can't be edited or canceled once it's submitted.